**Limits of `num_blocking` and the other `hook_execution_complete` counts**

The counts in Claude Code's `claude_code.hook_execution_complete` telemetry event (`num_success`, `num_blocking`, `num_non_blocking_error`) combine every hook for the event. They include the developer's own hooks unless the admin sets `allowManagedHooksOnly`, so they don't isolate a hook delivered from the Enterprise Admin Console. `num_blocking` has a second limit: it also counts a hook that never ran. When a hook has `"onFailure": "block"`, a missing program or a timeout blocks the tool call, and that block is counted.